**Getting 504s on big Claude Desktop requests through our gateway. What timeout should the load balancer have?**

There's no fixed number: it has to be longer than your slowest complete response. For Claude Desktop on 3P (third-party), set the response timeout that way on every proxy and load balancer on the route, not only on the LLM gateway. When a proxy's response timeout is shorter than the response takes, the proxy ends the request with its own error, such as `504`.

When you work out the slowest response, include the summary request that compacts a long conversation, since it carries the whole conversation. The `inferenceStreamIdleTimeoutSec` key is a separate setting, which you raise if the provider needs longer before its first output on a large request.